Anthropic publishes a release-notes entry for the system prompt of Claude Sonnet 5.5 at https://platform.claude.com/docs/en/release-notes/system-prompts/claude-sonnet-5-5. The entry shows the system prompt that the model uses in two places: on claude.ai and in the Claude apps. It covers Claude Sonnet 5.5 specifically, the model released on September 28, 2026 with the Claude API model ID `claude-sonnet-5-5`, which now has legacy status.